Two words end the first diagnostic run for a home-repair advice app built on Claude Fable 5.1, and the developer is tempted to ignore them and go on to measure real conversations:

```text
NOT WIRED
```

The message comes from the `drop_block_probe.py` self-test, which also exits with code 1. The test edits the first user message ahead of a `thinking` block and expects the API to report a drop, because preserved thinking requires the block's `signature` to match the earlier conversation. `NOT WIRED` means the edited replay returned no drop, so the check is not running for that request.

Measurement should stop there, since every later number would be meaningless. The causes to examine are a wrong model id, a platform without the controls, a missing beta header, a misspelled field, or a gateway that drops the `anthropic-beta` header or the `block_binding` field.